The merger-model skill, in the investment-banking plugin of Anthropic's anthropics/financial-services repository, has Claude gather six deal-term inputs. They are the offer price per share (or the premium to the current price), the consideration mix as % cash versus % stock, the new debt raised to fund the cash portion, the expected revenue and cost synergies with their phase-in timeline, the transaction fees and financing costs, and the expected close date.